**Can I see the YAML the MCP tunnel chart would produce without touching my cluster yet? I'm on the manual path, if that changes anything.**

Render it with `helm template`, and being on the manual path changes nothing. The Anthropic Helm chart for MCP tunnels on Claude Platform (research preview) takes one render command whether you use programmatic access through Workload Identity Federation or supply the credentials yourself:

```bash
helm template mcp-tunnel \
  oci://us-docker.pkg.dev/anthropic-public-registry/charts/mcp-tunnel \
  --version 2.1.0 \
  -n mcp-tunnel \
  -f values.yaml > rendered.yaml
```

Do this after editing `values.yaml` and before `helm install`. The manifests land in `rendered.yaml`, built for release `mcp-tunnel` in namespace `mcp-tunnel` from chart version 2.1.0, ready for you to read through.